**Q: Linking a bank from Claude Desktop keeps failing. I refresh the Plaid page when it's slow. Is that the problem?**

It could be, so stop reloading Plaid's page. When a Personal Finance link from Claude Desktop or Android fails, finish in the browser that Claude opened and don't reload. Plaid, the network that connects Claude to your bank, opens in your default browser from Claude Desktop and in a browser tab on Android. From Claude Desktop there's one more requirement: that browser must be signed in to Claude with the same account you use in the app. Personal Finance is in beta on Pro, Max, and Ultra plans in the US only.